# Walkthrough: automating a Claude Code plugin setup with JSON in and JSON out

A setup script needs to fill in the `userConfig` options of a plugin, meaning the settings that its manifest declares. `claude plugin configure` (Claude Code v2.1.285 or later) supports this with two flags: `--values-stdin` for input and `--json` for output.

**Before saving.** With `--json` alone, the script gets one object on stdout describing the current state:

```bash
claude plugin configure formatter@my-marketplace --json
```

Its fields are `schema`, `choices`, the starting `inputs`, and two sets of option names, `configured` and `unconfigured`.

**Saving.** The script writes a JSON object of option keys and single-line string values, then feeds it in:

```bash
echo '{"api_url": "https://example.com"}' > values.json
claude plugin configure formatter@my-marketplace --values-stdin --json < values.json
```

Only `api_url` changes, because options missing from the file retain what was saved earlier. With both flags present, the object reports the `saved` option names, along with the `unconfigured` names if Claude Code could read them back. The new values apply after a restart of Claude Code. Without `--json`, a successful save prints `Configuration saved. Restart Claude Code to apply it.`

**Handling a refusal.** Suppose the file misspells the key as `api_ulr`, which the manifest doesn't declare. An undeclared key, like a value that doesn't match its option's declared type, cancels the entire save. The command prints `Failed to save configuration:` with the reason and exits `1`. Because `--json` is set, a refused value also puts an object on stdout with a `refused` field. Its `message` explains the refusal, and its `option` key appears when one option is to blame, so the script should treat `option` as optional.